**Reference card: Claude Opus 5.6 field names across SDK languages**

Teams that call the Claude API from several languages meet the same field under different spellings. This card covers four fields that matter when migrating to Claude Opus 5.6.

| Base name | Java, PHP | C#, Go |
|---|---|---|
| `name` | `name` | `Name` |
| `toolset_name` | `toolsetName` | `ToolsetName` |
| `max_tokens` | `maxTokens` | `MaxTokens` |
| `output_config.format` | `outputConfig.format` | `OutputConfig.Format` |

Ruby spells the last one `output_config.format_`.

**`name` and `toolset_name`** belong to computer use through the `computer_toolset_20260801` toolset. A `tool_use` block is Claude's request to perform an action, and its `name` says which action; `input.action` is the wrong place to look. The result you return repeats that block's `toolset_name`. One turn from Claude Opus 5.6 can contain several such blocks, so read both fields per block and handle every block.

**`max_tokens`** needs headroom with structured outputs (JSON responses bound to a schema) and strict tool use (tool inputs bound to a schema). A Claude Opus 5.6 response can spend more output tokens than it hands back. Estimate the output with thinking included, then allow about double: roughly 6,000 for an expected 3,000.

**`output_config.format`** configures structured outputs and supersedes `output_format`, the deprecated parameter found in Claude Opus 4.5 and Opus 4.1 code. A request body that still carries `output_format` gets a 400 error without the `structured-outputs-2025-11-13` beta header. Python SDK v1.0 and later raises `TypeError` when the value is a schema dictionary. A Pydantic model passed to `parse()` or `stream()` needs neither an edit nor the header, because the SDK transmits it as `output_config`.